Widening a federation rule's scope may not give a CI job more access to the Claude API. The resulting token is also bounded by the role that the targeted service account holds in the organization, and an action has to be permitted on both sides. That role is `developer` unless you choose another. In the Anthropic Terraform provider, you choose it with the optional `organization_role` argument on `anthropic_service_account`, while the rule's side of the limit is its `oauth_scope`.